With `2023-06-01`, the Claude API changed what each streamed completion event contains. Before that version, every update repeated all the text generated so far:

```
" Hello", " Hello my", " Hello my name"
```

Version `2023-06-01` made completions incremental, so each update holds only the new piece:

```
" Hello", " my", " name", " is", " Claude."
```

The change was part of a new format for streaming server-sent events (SSE).